**Is `stop_reason` always there on advisor output?**

*Claude API, advisor tool beta. Logging `stop_reason` from each advisor result. Safe to assume it exists?*

Only when the consultation succeeded. The `content` of an `advisor_tool_result` block takes one of three forms, and two of them include the field:

- `advisor_result`: `text` and `stop_reason` (plaintext advisors such as Claude Opus 4.8)
- `advisor_redacted_result`: `encrypted_content` and `stop_reason` (encrypting advisors such as Claude Opus 5.6)
- `advisor_tool_result_error`: `error_code`, with no `stop_reason`

Encryption therefore doesn't hide the stop reason from you. If you set `max_tokens` on the advisor tool definition and the advisor reaches that cap, you'll see `stop_reason: "max_tokens"`. Check the `content` type first, and log `error_code` on the failure path.